**Q: A colleague told me the tool runner in the Anthropic Python SDK doesn't support server-side tools. Was that ever true, and is it now?**

It was true for a few months. The Anthropic Python SDK added its tool running helpers in version 0.68.0, released on 2025-09-17. The tool runner gained support for server-side tools in version 0.76.0, released on 2026-01-13.

Your colleague's description fits versions 0.68.0 through 0.75.0, which had the helpers but predated server-side tool support. Check which version your project installs. If it is older than 0.76.0 and you want the tool runner to work with server-side tools, upgrade to at least that release.